Prompt caching on Claude Platform on AWS covers tools, system prompts and message history, and reduces latency and cost. All of its capabilities are available: the 5-minute TTL (time to live), the 1-hour TTL and automatic caching. Thinking features carry over too. Adaptive thinking and the effort parameter take the same parameters as on the Claude API, as does extended thinking on the models that support it.